`cma-server-db`, `cma-server-keys` and `cma-server-upstream` are the Secrets that the self-hosted Claude Managed Agents server needs in the Kubernetes namespace `cma-server`. They hold the database password, two generated keys, and your Claude API key, in that order. Below, `PG_PASSWORD` is the database password and `UPSTREAM_KEY` is the Claude API key:

```bash
ENCRYPTION_KEY=$(openssl rand -base64 32)
kubectl -n cma-server create secret generic cma-server-db --from-env-file=/dev/stdin <<EOF
PGPASSWORD=$PG_PASSWORD
EOF
kubectl -n cma-server create secret generic cma-server-keys --from-env-file=/dev/stdin <<EOF
CMA_SERVER__API_KEY=$(openssl rand -hex 32)
CMA_STORE__CREDENTIALS_ENCRYPTION_KEY=$ENCRYPTION_KEY
EOF
kubectl -n cma-server create secret generic cma-server-upstream --from-env-file=/dev/stdin <<EOF
ANTHROPIC_API_KEY=$UPSTREAM_KEY
EOF
```